The `report-pack` skill in Anthropic's Small Business plugin tells Claude to offer a delivery schedule only once, after a run the owner found useful. Its reasoning is that a cadence offered on a pack nobody has seen yet is "a subscription pitch." The question is plain, such as "Want this every Monday morning?" On a yes, the cadence is saved with the report definition in `report-builder` and confirmed in one line. On a no or silence, the offer is dropped and never made again.